**We're about to publish a package from our experimental MCP extension. Any labeling rules?**

There are two, both at MUST level in SEP-2133, the Model Context Protocol extensions proposal created 2025-01-21 (status Final).

First, the experimental extension repository has to state clearly that it is experimental and not official, for example in its README, so nobody confuses it with an official extension.

Second, any package you publish from the experimental extension has to be named so that its experimental status is clear. A README notice alone doesn't cover the package, because the package name itself must show it.

SEP-2133 is preserved as the design as accepted. The current MCP specification governs anything changed since.